A recipe model may call for a list of ingredient objects with a lower and an upper count. In the Claude Ruby SDK, a structured outputs model (the class describing the JSON schema of Claude's reply) splits that declaration in two. The element type goes in square brackets, and the counts follow the closing bracket as keywords on the field:

```ruby
class Ingredient < Anthropic::BaseModel
  required :name, String
end

class Recipe < Anthropic::BaseModel
  optional :ingredients, Anthropic::ArrayOf[Ingredient], min_items: 2, max_items: 8
end
```

The bracketed type is `Anthropic::ArrayOf[T]`; `min_items:` and `max_items:` belong to `optional` or `required`, never to it.